A night-shift supervisor needs to know whether an event near midnight belongs to one day's numbers or the next. For some ERP records, neither the system nor the plant's profile supplies a time zone.

The data-consolidate skill in the Claude for Manufacturing plugin tells Claude not to invent a time or a zone in that case, even though the dataset contract requires a zoned `as_of` timestamp on every row. Claude marks the row's `as_of` as date-only, flags it and says which downstream checks are weakened:

- cross-source correlation in the `root-cause-capa` skill;
- cross-midnight attribution in the `daily-production-report` skill.

The second is the supervisor's concern. He is told that the assignment of those rows across midnight is weaker, and no made-up clock time is placed on them.